Ten is the most OpenTelemetry destinations that one organization can hold in the Claude API, and disabling one does not free a slot, because the cap includes disabled destinations. A newly registered one needs no separate step to switch its state on: it begins as `enabled`. Both rules apply to the telemetry destinations that `POST /v1/organizations/telemetry_destinations` creates.